# Forum answer: "I added a translator subagent and my other two disappeared"

**Question.** My localization agent on Claude Managed Agents (beta, `managed-agents-2026-04-01`) uses a `multiagent_20261001` block with two agents under `subagents`. I sent an update of the same type whose `predefined_agents` list held only a new translator. Now the translator is the only entry. I thought these updates merged.

**Answer.** They do merge, but lists are handled as whole values. Because your stored block and your update were both `multiagent_20261001`, every setting you omitted kept its stored value, at the top level and inside `subagents` and `workflows`. You did not omit `predefined_agents`, though. A list you send overwrites the stored one, so resend it with all three agents.

Before you do, decide which versions you want. Each entry in `predefined_agents` is tied to one fixed version of the listed agent. The version is chosen when your localization agent is created, and chosen again each time an update to it includes that list. Your repair includes the list, so any entry without a `version` will be set to whatever version is latest at that moment.

That setting is a snapshot. Suppose you improve the translator's system prompt next week. The localization agent will go on delegating to the earlier translator version, even if its entry never named a `version`, because updating an agent doesn't touch the agents that list it under `subagents` or `workflows`. To use the improved prompt, update the localization agent so that its list references the new translator version, again with all three entries present.